**The Additional setup needed card in Claude Desktop**

The **Additional setup needed** card appears in Claude Desktop for Claude for Government on a Windows device that lacks the **Virtual Machine Platform** optional feature (`VirtualMachinePlatform`). It is shown to users who have Cowork, the app's agentic workspace, or Advanced file analysis in Chat. The card has an **Enable** button, which asks Windows to run PowerShell as an administrator. A standard user cannot approve that request.